**Turning Claude's keyword output into a Python list**

A loop that searches a vector index once per keyword needs the keywords as a Python list, but Claude returns them as text. The Claude Cookbook's Pinecone retrieval-augmented generation (RAG) tutorial, published February 18, 2024 for claude-2.1, bridges that gap by asking Claude for a JSON object with a single `keywords` property and then parsing the reply in two steps. The string `keyword_json` goes through `json.loads`, and the `"keywords"` entry of the result becomes `keywords_list`.

```python
keyword_json = "{" + get_completion(create_keyword_prompt(USER_QUESTION))
data = json.loads(keyword_json)
keywords_list = data["keywords"]
```

Here `get_completion` and `create_keyword_prompt` are the tutorial's own helper functions.